A planner met a prospective client last week, and the client mentioned an account detail during that conversation. Today the client's statement arrives with that figure cut off, along with another number that was never discussed. The planner wants to know what will appear in each gap.

The prospect-intake skill of Anthropic's Claude for Financial Advisors plugin tells Claude never to fabricate a figure that isn't legible or present. The undiscussed number is marked "— not shown on file provided". There is one exception. If a connected meeting-intelligence tool, for example Zocks, already captured the fact in a prior conversation with the prospect, Claude uses that fact rather than flagging it missing. It must always be labelled as coming from that conversation. So the detail the client mentioned can fill its gap, with that label, provided the tool captured it.